A consultant is drafting an inventory report for a client and asks which details about an Anthropic Workspace he can pull through Terraform before he designs the columns.

The `anthropic_workspace` data source in the Anthropic Terraform provider exposes ten read-only attributes. For identity there are `id`, `name` and `display_color`. For timing there are `created_at` and `archived_at`. Encryption is covered by `compartment_id` and `external_key_id`. The remaining three are `tags`, `user_profile_id` and `data_residency`.

Most are strings. The exceptions are `tags`, a map of strings, and `data_residency`, a nested attribute that holds `allowed_inference_geos`, `default_inference_geo` and `workspace_geo`. The consultant supplies only the required `workspace_id` argument and can map each of these attributes to a column. The provider is in public beta, and breaking changes may require updates to his configuration.